**Q: What's the Python code to make a Claude Agent SDK agent use one of my output styles?**

Pass a JSON string naming the style in `settings`, and add `setting_sources=["project"]`. Output styles are markdown files in the working directory's `.claude/output-styles/` folder that shape the agent's writing for an audience. This example selects `executive.md`:

```python
from claude_agent_sdk import ClaudeAgentOptions, ClaudeSDKClient

MODEL = "claude-opus-5-5"

async with ClaudeSDKClient(
    options=ClaudeAgentOptions(
        model=MODEL,
        cwd="chief_of_staff_agent",
        settings='{"outputStyle": "executive"}',
        setting_sources=["project"],
    )
) as agent:
    await agent.query("Tell me in two sentences about your writing output style.")
    async for msg in agent.receive_response():
        print(msg)
```

The `cwd` option points to the directory that holds `.claude/output-styles/`. Without `"project"` in `setting_sources`, the SDK doesn't load the style file.